A long-running FastMCP tool can announce how far along it is and record log entries, according to the Python MCP Server Implementation Guide in the mcp-builder skill (`anthropics/skills`). In its search example, the tool reports `0.25` with "Starting search..." and later `0.75` with "Formatting results...". Three logging methods are listed: `ctx.log_info(message, data)`, `ctx.log_error()` and `ctx.log_debug()`. All of these live on `ctx`, the injected `Context` parameter, and the progress method is `ctx.report_progress(progress, message)`:

```python
results = await search_api(query)
await ctx.report_progress(0.75, "Formatting results...")
```